**Keeping participants' video in sync in the Zoom Video SDK for Web**

Reacting to changes in participants' video means two moves: `stream.attachVideo()` at `VideoQuality.Video_360P`, with the element appended, when the action is `'Start'`, and `stream.detachVideo()` otherwise. Both use the `userId` from the event payload. The partner-built Zoom plugin's video-sdk skill, part of Anthropic's knowledge-work-plugins repository, flags this listener as critical, and the Zoom Video SDK for Web event behind it is `peer-video-state-change`.

```javascript
client.on('peer-video-state-change', async (payload) => {
  const { action, userId } = payload;
  if (action === 'Start') {
    const element = await stream.attachVideo(userId, VideoQuality.Video_360P);
    document.getElementById(`video-${userId}`).appendChild(element);
  } else {
    await stream.detachVideo(userId);
  }
});
```